**Who made this project? Is the creator in the chat project usage data?**

Usually, yes. Rows from Get Chat Project Usage (beta, `GET /v1/organizations/analytics/apps/chat/projects`, Claude Enterprise plan, `read:analytics` key) include `created_by`, a user object with this shape, shown with placeholder values:

```json
"created_by": {
  "id": "id",
  "email_address": "email_address",
  "type": "user"
}
```

`id` is a tagged user identifier such as `user_...`, `email_address` is that person's email, and `type` is always `"user"`. The whole object is null in two situations: the project was deleted before attribution was recorded, or the creator's account no longer exists. Test `created_by` for null before reading `email_address` from it.